# Decision guide: which Claude Code hook event reacts to directories and files

Claude Code has several hook events that respond to where Claude is working. Choose by what actually changes.

| Situation | Event |
| :- | :- |
| Someone runs `/add-dir` mid-session | `DirectoryAdded` |
| An SDK client sends the `register_repo_root` control request | `DirectoryAdded` |
| A directory is passed with the `--add-dir` startup flag | `SessionStart` |
| A shell command in the main conversation runs `cd` | `CwdChanged` |
| A watched file is modified on disk | `FileChanged` |

**Preparing a new repository.** Use `DirectoryAdded` for work such as installing dependencies. It stays silent for directories given with `--add-dir` at startup, for additions on the `/permissions` Workspace tab, and for a path that is already a working directory or inside one. A team that uses both `/add-dir` and `--add-dir` needs hooks on both `DirectoryAdded` and `SessionStart`.

**Reacting to a file, whoever changed it.** Use `FileChanged`. A filesystem watcher drives it, so it doesn't depend on tool calls. An `Edit` or `Write` call, a script that Claude runs with `Bash`, and a program outside Claude Code all trigger it. Reloading environment variables after a project configuration file changes is a common use.

**Reacting to movement between directories.** Use `CwdChanged` to reload variables or activate a toolchain. It can't keep Claude out of a directory, because it has no decision control. From its JSON output Claude Code takes `watchPaths`, which sets the files that `FileChanged` watches dynamically, and `systemMessage`, while `continue` is dropped. Interactive sessions show the `systemMessage` as a short terminal notification, and it never enters the SDK message stream.